**Task direction versus user approval between agents**

An agent's message never counted as approval from the user in Claude Code, and version 2.1.198, released July 1, 2026, kept that rule. What the release changed was how instructions were received: messages sent by a launching agent were now taken as ordinary direction for the task. The recipients covered by this change were subagents.